A business outside the United States should not receive reports that presume dollars, a calendar financial year or American tax law. Anthropic's Small Business plugin permits those three assumptions only when the business context says the business is in the US. Any skill that outputs an amount, writes a date in prose, or refers to a period like "this quarter" is bound by this plugin-wide rule, which is kept in the knowledge-work-plugins repository on GitHub as `small-business/shared/currency-and-locale.md`.